**Local process, HTTP connection, or inside the application**

Tools for a Claude Agent SDK agent can come from three kinds of places. Some are served by a process on the local machine, such as a filesystem server launched with `npx`. Others sit behind an HTTP URL, such as `https://code.claude.com/docs/mcp`. A third kind executes directly inside the developer's own SDK application. All three are MCP servers, which speak the Model Context Protocol, and the Agent SDK can use any of them.